A developer running a recipe-planning app has watched the Claude API bill climb for three months. Her manager wants to know where the money goes and what will be done about it, and a loose list of tips won't answer either question.

The `/claude-api cost-optimize` workflow fits this request. It is a whole-project cost pass over request shape, caching, loop structure, output, batching, effort and model, and it finishes with two deliverables. The first is the cost profile and plan, which explains the starting assumptions, where the tokens are spent and which levers (individual cost-reducing techniques) were chosen or skipped. The second is the changes themselves, delivered as diffs. She can hand the first to her manager as the explanation and take the second to code review.